**What actually happens when our whole company hits its Claude Enterprise spending cap? Do we get any warning?**

Usage stops for everyone. The control is called the organization spend limit, and it sets the cap for what your entire Claude Enterprise organization can spend. Once it is reached, members can't continue until the limit is raised or the next billing period begins. Usage can go slightly over a limit before it pauses.

You do get warning: alerts go out at 75% and at 90% of the organization spend limit. Those two alerts are your chance to decide whether to raise it. Changing spend controls takes the Owner or Primary Owner role, in an organization on usage-based billing.